`uname -m` and `ldd --version`, run on a Linux SSH host, determine which builds of Claude Desktop's remote server and Claude Code to preinstall there for SSH remote sessions.

```bash
uname -m
ldd --version
```

The remote server build is `linux-amd64`, or `linux-arm64` where `uname -m` prints `aarch64`; glibc and musl hosts take the same server build. Claude Code's build is `linux-x64`, or `linux-arm64` on aarch64. Where `ldd --version` names musl, Claude Code needs `linux-x64-musl` or `linux-arm64-musl` instead.